A first-year teacher planning the rest of a unit wants to know where today's math content heads next, so that he can see what his students are being prepared for. A check built with the `k12-check-for-understanding` skill, part of Anthropic's k12-teacher-skills GitHub repository, gives him that in the last of six rows in its meta block, the labeled rows describing the check.

That row is `Leads to`. The skill's math reference file tells Claude to list there the 1–2 most relevant forward-progression standards, by code. It differs from the row just before it, `Prerequisite standards`, which looks backward, holds 1–3 standards and adds a short gist to each code. For the forward direction the instruction asks for the codes, so the teacher should expect one or two of them.